**Skills and Claude's directory**

Skills aren't a standalone submission type in Claude's directory. An author can't list a skill by itself in the way that a remote MCP server is listed as a connector through the developer portal at claude.ai/directory/manage. Distribution through the directory is still possible: the author bundles the skills in a plugin and follows the plugin submission process. Anyone on a paid Claude plan can submit through the portal.